With group-based Claude Code managed settings, an organization keeps a list that maps user groups to settings profiles in ranked order. The list can also name a catch-all profile, which covers users who are in no listed group. A replacement of that list is logged in the Claude Compliance API activity feed as `org_claude_code_managed_settings_assignments_updated`:

```
GET /v1/compliance/activities?activity_types[]=org_claude_code_managed_settings_assignments_updated
```